So that the owner receives the 30-day content brief in the format they chose, Claude is instructed never to fall back on a markdown file by default. It is told to look in the `## Business context` block for the owner's stored `Output preference` and follow it. This is a rule of the shared style guide `shared/artifact-style.md`, applied in the Output instructions of the content-strategy skill in Anthropic's Small Business plugin.